The `download_id` field ties together the events of one asynchronous download in the Claude API's browser use tool (`browser_toolset_20260801`). Your application chooses the value, which must be non-empty, and repeats it in each `state_changes` entry of the `browser_state` blocks it returns. `download_started` belongs on the result of the click or navigation during which the transfer began. `download_completed` belongs on the result of whichever later call is running at the finish, even when that call, such as `screenshot`, has nothing to do with the file.